**Q: Could one "stop" script for our MCP tunnel serve both emergencies and planned retirement? We have a Helm deployment and a Compose one.**

For Helm, yes. For Docker Compose, the script needs two branches. With MCP tunnels on Claude Platform (research preview), a Helm deployment is stopped by one command whether you suspect a breach or are simply decommissioning:

```bash
helm uninstall mcp-tunnel -n mcp-tunnel
```

Compose uses this when a breach is suspected:

```bash
docker compose down --timeout 0
```

and this for planned decommissioning:

```bash
docker compose down
```

Stopping the tunnel stack is only the first step in both procedures. Each one also has you archive the tunnel, and a planned teardown finishes by removing stored credentials. Claude Enterprise customers follow their own steps.